**Q: Which kinds of listener logic in the email-agent demo actually justify a call to a model?**

The listener-creator skill in the email-agent demo, part of Anthropic's claude-agent-sdk-demos repository, lists five cases in which a listener (a TypeScript file that handles email events) should use AI through `context.callAgent()`:

- detecting urgency, importance or sentiment
- classifying email content or intent
- extracting structured data from email bodies
- making nuanced decisions based on context
- any logic that involves "understanding" the email content

The call takes a prompt, a schema for the result and a model name:

```typescript
const result = await context.callAgent<ResultType>({
  prompt: "Your prompt with email content",
  schema: {
    type: "object",
    properties: { field: { type: "string" } },
    required: ["field"]
  },
  model: "haiku" // or "sonnet" or "opus"
});
```

The skill's general rule is to default to AI unless the filter is purely identity-based.